The Celigo plugin in the Claude marketplace offers slash commands alongside its skills. They include the following six:

```
/celigo-handlebars
/celigo-mapping
/celigo-plan-integration
/celigo-review-config
/celigo-sql
/celigo-troubleshoot
```

In order, these handle Handlebars expressions, field mappings, the planning of a new integration, review of a pasted resource config, SQL for RDBMS exports and imports, and diagnosis of a flow that is failing, partial, empty or stuck.